A middle school science teacher fixed a confusing step in one of the skills in Anthropic's k12-teacher-skills GitHub repository and wants to send the change in. Her worry is the school year: if other teachers hit problems with her fix in October, will she be obliged to answer them?

She will not. Section 6, "Support and Warranties," of the project's Individual Contributor License Agreement v2.2 says contributors are not expected to support their Contributions, meaning the original work they intentionally submit to Anthropic, PBC, except to the extent they want to. The agreement names three options: support for free, support for a fee, or no support at all. She can help when she has time, arrange paid help, or submit the change and leave it there.